**Q: Slash commands in Claude Code: still a thing?**

Yes, under a shorter name. Claude Code now calls them simply "commands," because the word "slash" was dropped from the product copy. The commands themselves are still written with a leading slash, as in `/schedule`, `/teleport` or `/usage-credits`. You'll continue to meet "slash commands" in older docs, blog posts and community content, but "commands" is the word to use when searching the Claude Code docs. Don't confuse this rename with a similar-sounding one: what used to be called "custom commands" became skills, whereas "slash commands" became commands.